Local sessions in the Claude Enterprise Compliance API carry IDs prefixed `clls_`. Their `product_surface` field, which identifies the originating product, is `cowork`, `claude_code`, `claude_science`, `claude_in_chrome`, or a value that starts with `office_agents`. Remote sessions use the ID prefix `cse_`, and their `product_surface` is `cowork_remote`, `claude_tag`, or `claude_projects`. Coverage is stable for Cowork (local and remote), Claude Code, and Claude for Microsoft 365 sessions, and it is in beta for the remaining products.